**Four ID variables that accompany the token file in Kubernetes WIF**

`ANTHROPIC_FEDERATION_RULE_ID` and three other ID variables sit next to `ANTHROPIC_IDENTITY_TOKEN_FILE` in a pod spec for Workload Identity Federation (WIF):

```yaml
- name: ANTHROPIC_FEDERATION_RULE_ID
  value: fdrl_...
- name: ANTHROPIC_ORGANIZATION_ID
  value: 00000000-0000-0000-0000-000000000000
- name: ANTHROPIC_SERVICE_ACCOUNT_ID
  value: svac_...
- name: ANTHROPIC_WORKSPACE_ID
  value: wrkspc_...
```

The workspace variable is required when the federation rule covers multiple workspaces. Once the environment is set this way, the Anthropic SDK refreshes the access token for the Claude API automatically.